A cell in a single-cell RNA-seq dataset that shows fewer than 200 genes suggests a technical failure, and low numbers in general point to poor capture. Cells typically show somewhere between 200 and 5,000 genes, a figure that correlates strongly with the total counts per cell. A gene is included in that figure once it has at least 1 count. The scverse guidelines in the single-cell-rna-qc skill, part of the bio-research plugin in Anthropic's knowledge-work-plugins repository, call this metric gene detection (genes per cell).